**Why a scheduled run waits instead of starting**

A run that is held back at its scheduled time may be waiting for an hourly count to reset. Claude Code allows each account 100 per hour across recurring and one-off runs of its cloud scheduled tasks, and any beyond that wait for the reset. No overage exists for this cap, which is counted apart from subscription usage. It is the limit on scheduled runs for the research preview feature formerly named routines.